During a review of tools for his group, a staff engineer at a logistics company raises a doubt. His developers plan to put Zoom calls into an Android app for dispatchers, and he asks whether the guidance they found rests only on how-to articles or also on listings of the actual code elements.

The Meeting SDK Android Guide, a file in the partner-built Zoom plugin for Claude in the GitHub repository anthropics/knowledge-work-plugins, answers this in its validation snapshot, where it records what it was checked against. Besides crawled documentation, it lists an API reference snapshot that includes maps of classes, interfaces and functions. Those maps came from the `index.html`, `annotated.html`, `classes.html` and `files.html` pages, along with the `functions*` pages. The engineer can tell his team that API reference material was part of the guide's validation.